Speed matters in a live pub-quiz app, so its hint requests to Claude ask for fast mode. The developer expected the error log to flag any time a backup model couldn't honor that setting. The log is empty, and he concludes that every hint ran as configured.

An empty log doesn't prove it. The app uses server-side fallback, a beta feature of the Claude Messages API that reruns a refused request on another model. A fallback model that lacks the request's effort level, thinking type, or fast mode uses its own default for that setting, and the API returns no error.

To find the affected hints, he can look for a `fallback_message` entry in `usage.iterations` and read the response's `model` field to see which model answered. Naming tested models in `fallbacks`, up to three of the requested model's permitted fallback models, lets him decide which model takes over.